**Q: Why would one customer appear twice in a top-customer ranking pulled from QuickBooks?**

According to the data-sources reference for growth-pulse, a skill in Anthropic's Small Business plugin, this comes from the QuickBooks sales-by-customer summary. Whenever a customer has sub-customers or jobs, the summary emits a parent summary row and a separate total row for that customer. Both rows carry the same amount, and the report's own top-customer list contains both.

The skill tells Claude to filter out rows whose metadata type marks them as a total before ranking customers or computing concentration. Without that filter, one customer occupies two slots in the ranking and the concentration figure comes out inflated.